**Claude Tag's permission check is blocking API calls because Claude Sonnet 5 was switched off on our Enterprise plan. How do we undo it, and must we reconfigure our routines?**

No reconfiguring is needed. An Owner or Admin opens the **Models** page at `claude.ai/admin-settings/models` and turns Claude Sonnet 5 back on under **Model access**, since the auto mode permission checker runs on that model. If members use personal connectors in channels, turn on Claude Opus 5 there as well. Sessions and routines keep running on the models you chose for them, and any auto mode allow rules you already added can stay. A routine picks up the change on its next run, which should complete the API calls that were being blocked.